**Do credentials in Claude Managed Agents have exactly the same operations as vaults? I mapped six and figured I was finished.**

You are one short. A vault, the container for secrets, has six operations. A credential, one individual secret in a vault, has seven: CreateCredential, ListCredentials, GetCredential, UpdateCredential, DeleteCredential, ArchiveCredential and McpOauthValidate. The first six parallel the vault operations. The seventh, McpOauthValidate, validates an MCP OAuth credential and has no vault-level counterpart. All seven sit under `/v1/vaults/{vault_id}/credentials`, with the extra one at:

```
POST /v1/vaults/{vault_id}/credentials/{credential_id}/mcp_oauth_validate
```

These endpoints belong to the Managed Agents beta, so raw requests need the header `anthropic-beta: managed-agents-2026-04-01`.